**Q: Which HTTP header for Claude Admin API calls? I always use `x-api-key`, but now I have an `org:admin` token.**

Put the token in the `Authorization` header with the `Bearer` prefix:

```
Authorization: Bearer <credential>
```

That form accepts both credentials for managing an organization: an Admin API key and an access token with the `org:admin` scope, the short-lived token used with Claude Console organizations. An Admin API key has a second option and can go in the header you're used to:

```
x-api-key: <credential>
```

If your code may receive either a key or a token, standardize on `Authorization: Bearer`, since that header works for the two of them.